**A fact-checking bill that is mostly reading**

Priya runs the fact-checking desk at a travel magazine. Her research agent uses a top-tier model for everything, including wading through long web pages, and she wants that model's judgment without paying it to read.

The orchestrator pattern for Claude Managed Agents (beta `managed-agents-2026-04-01`), described in a Claude Cookbook notebook published July 2, 2026, divides such a workload between two models. A frontier model, the orchestrator, plans the research and synthesizes the final answer, and it never touches a raw web page. Cheap worker models handle all of the reading, working in parallel, each in its own context window, and they report back distilled findings.

Priya defines a worker agent limited to `web_search` and `web_fetch`, then an orchestrator agent with no tools of its own and a `multiagent` block that lists the worker.